A backend engineer named Tomasz has a new machine and a free afternoon. He wants a working local copy of Anthropic's Claude example notebooks, with dependencies installed, so that he can add a guide of his own.

The CONTRIBUTING.md of the Claude Cookbooks (anthropics/claude-cookbooks) gives the order of steps. First comes uv, the recommended package manager, installed by script or with Homebrew:

```bash
curl -LsSf https://astral.sh/uv/install.sh | sh
# or
brew install uv
```

Next he clones the repository and enters it:

```bash
git clone https://github.com/anthropics/claude-cookbooks.git
cd claude-cookbooks
```

Then he sets up the development environment with one of two commands:

```bash
uv sync --all-extras
# or
pip install -e ".[dev]"
```

The `uv sync --all-extras` command creates a virtual environment and installs the dependencies. The pip command is the alternative for a contributor who uses pip in place of uv.